**Q: I figured the most local version of a Claude Code skill always wins. So if our company rolls out a review skill, can't a developer just replace it with a same-named skill in their project?**

It works the other way around. Enterprise skills, meaning those that administrators deploy through Claude Code managed settings, have the highest priority. When a personal or project skill has the same name as an enterprise skill, the enterprise one overrides it. That precedence is why enterprise deployment is the right choice for mandatory standards, security requirements, compliance workflows and coding practices that have to be consistent across the organization. The test is the word "must": choose managed settings when a practice is required everywhere.